Finding the type `coordinator` on an existing agent in the Claude Managed Agents beta means the agent has the older kind of multiagent configuration, which existing agents can still hold. The newer shape uses the type `multiagent_20261001` and has three optional members named `workflows`, `subagents` and `advisor`. Each member is set with `{type: "enabled"}` or `{type: "disabled"}`, and the whole object goes in the agent's `multiagent` field.